# Comparing the three skills in the FXMacroData plugin

The FXMacroData plugin for Claude includes three skills, named `fxmacrodata`, `macro-evidence` and `research-provenance`. Each is described from a different angle: by data topic, by research task, or by the evidence that is kept.

| Skill | What it does | Where it applies |
|---|---|---|
| `fxmacrodata` | Tells Claude to use FXMacroData tools | Topics including currency pairs, FX spot rates, central-bank policy rates, CPI/inflation, GDP, jobs data, bond yields, commodities, COT positioning, FX sessions and economic release calendars |
| `macro-evidence` | Researches macro releases, currency drivers, policy curves and positioning | Macro briefs, release context and comparative currency research |
| `research-provenance` | Preserves source, revision and publication-time evidence | Uses including comparing releases, reviewing forecasts and studying historical availability |

In the table, FX means foreign exchange, CPI is the consumer price index, GDP is gross domestic product, and COT stands for Commitments of Traders.

The `fxmacrodata` skill is described by subject matter, and its topics run from currency prices to economic indicators and calendars.

Method is part of the description of `macro-evidence`. It conducts its research with FXMacroData tools and with explicit source evidence.

Provenance means the record of where something came from. In macroeconomic research, `research-provenance` keeps three parts of that record: the origin of a figure, its revisions, and the time at which it was published.